**Q: A colleague told me the only way to update the schema in the email-agent demo from claude-agent-sdk-demos is to install the sqlite3 command-line tool. Is that right?**

That's one of three ways. The email-agent demo in anthropics/claude-agent-sdk-demos lets you run a database migration by any of these routes:

1. **Manually with the SQLite CLI**, redirecting the file in: `sqlite3 database/emails.db < database/migrations/add-imap-uid.sql`.
2. **Inline with Bun**, passing a short script to `bun run -e` that opens the database through `bun:sqlite` and executes the SQL.
3. **Programmatically in TypeScript**, with code that imports `Database` from `bun:sqlite`, reads the migration file using `readFileSync`, and calls `db.exec(migration)`.

All three apply the same SQL file to `database/emails.db`. The second and third use Bun's `bun:sqlite` module in place of the `sqlite3` command.